**The request that reaches an MCP upload target**

An upload target is the URL and headers that a remote MCP server returns so that a Claude user's file can be delivered, under the experimental `io.modelcontextprotocol/files` extension. After the upload request, Anthropic's servers send each file to its target at most once. Every request has a `Content-Length` and the headers the server listed. Without a `form` field, the body is the file, with a `Content-Type` if one was listed. With `form`, the request is `multipart/form-data`.